Browsers keep piling up on the server of a real-estate listings checker. Every job finishes and Claude's answers arrive, yet the browser each job started is still open afterward. The developer had expected the end of a run to shut it down.

With the SDK browser toolset (beta, Python and TypeScript), the tool runner, which drives the agentic loop, never closes the toolset. Closing it is the developer's job once the work is done.

The object to close is the same one handed to the runner. A driver, the code that operates the browser, is connected by listing the instance itself in `tools`: `tools=[browser]` in Python and `tools: [browser]` in TypeScript. For cleanup, Python code can open the driver in a `with` block, and TypeScript code can call `await browser.close()` in a `finally` block.